**Spotting new work and self-built automation in a smart report**

A Claude Enterprise organization that wants to see what people have automated for themselves can run a smart report, Claude's analysis of a sample of team transcripts, and read the part called "Automating their own work." If the question is instead what work was new to the organization, the same report covers it separately under the heading "New to the organization."